**Decision guide for working on the Anthropic Terraform provider**

Each situation below comes up when working with the repository anthropics/terraform-provider-anthropic.

**You found a bug.** Open an issue on GitHub. Include the steps to reproduce it, the expected behavior, the actual behavior, environment details, and relevant logs or error messages.

**You have a question.** Open a discussion on GitHub.

**You are contributing on behalf of your employer.** If the employer may have rights in your contribution, it should sign Anthropic's Corporate CLA (Contributor License Agreement). Write to opensource-cla@anthropic.com to arrange it.

**You need to know which license covers a file.** The project is under the Apache License, Version 2.0, unless the file's header names another license. The NOTICE file lists the files in that second group.

**You want to run acceptance tests.** Set the `TF_ACC` environment variable, bearing in mind that these tests work with real cloud resources and could incur fees:

```sh
$ TF_ACC=1 scripts/test
```

**You are about to try a local build against a configuration.** A local build is used through `dev_overrides`, a block in `~/.terraformrc` that points Terraform at your checkout:

```hcl
  provider_installation {
    dev_overrides {
      "anthropics/anthropic" = "/local/path/to/this/repo"
    }
    direct {}
  }
```

Do not run `terraform init` in this setup. Go straight to `plan` or `apply`, unless the configuration uses modules, in which case `terraform get` comes first.